A night-school student named Dele has a MySQL query from a class exercise that fails, and next week's lesson wants the same query written for Postgres. He also has a CSV of bus ridership figures and a question about it. He has no budget for software and would rather not sign up for anything.

According to its Claude marketplace listing, the Supersql plugin handles both jobs inside Claude, free and with no account. For SQL, it lets people check, fix, convert and explain queries for three systems: Postgres, MySQL and SQLite. For data, it lets them ask questions of a CSV, Excel, Parquet or SQLite file. Dele adds Supersql to Claude, asks for his query to be fixed and converted to Postgres, then asks his ridership question of the CSV. Work on his own databases would be a separate matter, since that requires the Supersql app on a Mac.